**Finding out which tools an MCP server offers, from C#**

After connecting to a Model Context Protocol (MCP) server, a C# client asks what tools that server exposes, so that it can show them to the user and offer them to Claude. One awaited call on the connected `McpClient` retrieves them, and a `foreach` loop can then read each tool's name from `tool.Name`. In the C# MCP SDK, that call is `ListToolsAsync()`.

```csharp
// mcpClient was created with McpClient.CreateAsync(clientTransport)
var tools = await mcpClient.ListToolsAsync();
foreach (var tool in tools)
{
    Console.WriteLine(tool.Name);
}
```